**No cache read, no token to send**

Reading nothing from the cache is the most common reason that a refused Claude request comes back with `null` where a token was expected. A response that omits the field entirely points elsewhere: the beta header `fallback-credit-2026-07-01` has to be on the first request, the one that gets refused. A refusal in either state is simply retried with no token. The value in question is the fallback credit token, part of Claude Platform's fallback credit beta.